**Comparing three rule-related skills in the Redocly plugin**

The Redocly plugin for Claude has three skills that involve `redocly.yaml`, the file that holds a project's recheck settings and can hold its lint rules. They differ in what they act on and in when they apply.

| Skill | Applies when | What it does |
|---|---|---|
| `recheck-config` | The recheck block and `recheck/*` presets in a project's `redocly.yaml` are being created or tuned | Chooses presets, sets severities from measured counts, adds exceptions, adopts a baseline and validates |
| `recheck-lint` | Markdown is being written or edited in a project whose `redocly.yaml` has a recheck block or a `recheck/*` preset in `extends` | Has Claude run `redocly recheck` on the touched files before committing them |
| `redocly-lint-rules` | A user wants a convention enforced, among other cases | Implements a Redocly CLI lint rule in the user's `redocly.yaml` or in a custom plugin |

The first two skills concern the same settings from opposite sides. With `recheck-config`, the settings themselves are the object of the work, and severities are based on measured counts. With `recheck-lint`, the settings are a precondition: the skill depends on the recheck block or preset already being present, and the work is an edit to Markdown followed by this command on the files that changed:

```
redocly recheck
```

The third skill targets API descriptions. A rule implemented through `redocly-lint-rules` is written for an OpenAPI, AsyncAPI, Arazzo, Overlay, OpenRPC or GraphQL description, and it can live in either of two places, the `redocly.yaml` file or a custom plugin.